# Memo to a New Teammate: Where SPIFFE Login to the Claude API Works

You asked which of our services could use their SPIFFE identity to call the Claude API, so here is how I sort them.

The mechanism is Anthropic's Workload Identity Federation (WIF). A service gets a JWT-SVID, which is its SPIFFE identity packaged as a signed JSON Web Token, and presents it to Anthropic's token-exchange endpoint. The token type is not negotiable. WIF takes JWT-SVIDs and does not accept X.509-SVIDs, so my first question for any team is whether their service can fetch the JWT form.

My second question is where the service runs. With SPIRE, the answer is simple: any place SPIRE Agent runs will do. That covers Kubernetes pods, virtual machines and bare-metal hosts alike.

One case goes down a different road. Our staging cluster has no SPIRE at all. A cluster like that can use WIF with Kubernetes, which authenticates with the cluster's native projected service-account tokens in place of JWT-SVIDs.

My third question is who issues the identity, and it matters less than people expect. SPIFFE is the CNCF standard for workload identity, SPIRE is its open-source reference implementation, and several commercial products conform to it too. Anthropic federates with any of them, provided the product emits OIDC-compatible JWT-SVIDs. In practice that means checking two claims, `iss` and `iat`. Anthropic insists on both, the JWT-SVID spec requires neither, and so a product has to be configured to fill them in. The other two claims, `sub` and `aud`, are consistent everywhere: the spec defines `sub` as the workload's SPIFFE ID, and the caller supplies `aud` when fetching the token.